At a garden centre, the payroll clerk keeps getting the same question from weekend staff: how do the company's paid leave rules work for someone who isn't full time? The handbook is long, and she would like a short explanation that she can check and pass along.

Policy guidance is one of the listed uses of the Human Resources plugin for Claude, found in the Claude marketplace on claude.com. The listing's example prompt for it reads: "Summarize our PTO policy and how it applies to part-time employees". PTO stands for paid time off. The prompt asks for two things at once, a summary of the company's own policy and an account of how that policy applies to one group of staff.

The clerk adds Human Resources using the "Add to Claude" button on its listing, then puts that request to Claude.